**We don't have any evals yet. Am I right that the Claude 5.5 webinar shows how to build them from our own work?**

You are. In Anthropic's on-demand webinar "Building with the Claude 5.5 Family," the Applied AI team shows how to build an eval suite, a set of tests for judging a model's output, from your own tasks. The team then covers three uses for that suite. One is choosing the right model, which in this session means deciding between Claude Opus 5.5 and Claude Sonnet 5.5. Another is to "hill-climb on quality," that is, to improve results step by step against the evals. The third is reusing the same suite as new Claude models ship.